Oscilloscope screenshots and long serial-port dumps swell every session of a circuit-debugging agent built on the Claude API. The model it uses runs the preserved-thinking check, under which client-side rewrites of earlier turns invalidate the thinking blocks (the model's stored reasoning) that follow them.

The first remedy comes before sending: downscale each screenshot and cut each dump to size ahead of the first request that carries it. For later clearing, use the server-side edits, context editing or compaction, which the check does not count as history edits.

Two client-side options also stay valid. One is a compaction that replays nothing earlier: the history is replaced by one summary message. The other is a prune after which the client drops every later thinking block. That second route has a price, because the reasoning in those blocks, such as the agent's working theory about a faulty capacitor, is lost.